**Q: Time needed for the Teaching AI Fluency quiz? I have a short break between meetings.**

Claude Academy lists the Teaching AI Fluency course quiz at 9 minutes. It contains 12 questions, so the listed time averages out to 45 seconds per question. A 15-minute break would cover the listed duration with some room left over. The questions revisit how to teach the 4Ds, the Delegation-Diligence and Description-Discernment loops, and the course's assessment and assignment strategies, so do any review of those topics ahead of the break. Passing requires 80% or higher, and a pass adds the completion badge to your account.